For building PowerPoint-compatible slides without leaving Claude, the Claude marketplace has a plugin devoted to presentations. It goes by two names: the listing's title is Brightdeck, while the description calls it A.I. Slides by Brightdeck. Both names refer to the same plugin, which is described as a way to "create PowerPoint presentations right inside Claude."